The founder of a small token startup has just set up TRES Finance and asks Claude to work out the company's gains immediately. Nobody on the team has yet decided how disposed assets should be matched to acquired ones.

That decision has to come first. In TRES Finance, an organization must have a cost basis strategy, meaning a costing method such as FIFO or LIFO, defined before any cost basis calculation can run.

The tres-cost-basis skill in the TRES Finance plugin for Claude Code treats this as a prerequisite gate. It tells Claude to run the gate automatically whenever the user wants to calculate cost basis, or when the user first asks for help with cost basis. If a strategy exists, Claude moves on; if not, the founder is asked to choose one. In the skill's words, "This gate ensures no calculation runs without an explicit strategy choice."